Marcus maintains the developer tooling at a small fintech startup, where Claude Code authenticates to Amazon Bedrock with a token in `AWS_BEARER_TOKEN_BEDROCK`. He sees that whenever someone starts using a new model, there is one additional request before things work. Nothing fails, yet the extra call puzzles him.

A likely cause is a missing `bedrock:GetInferenceProfile` permission. Claude Code uses it to resolve an application inference profile ARN to its backing foundation model and pick the right request shape. Without it, Claude Code recovers automatically by retrying once with the alternate shape. Requests still succeed, but every new model adds one round-trip.

Deployments like Marcus's are affected most often, because a bearer token's policy is typically narrower than a full IAM role. Granting `bedrock:GetInferenceProfile` in the token's policy avoids the retry.